Suppose a tool's `unit` property allows only `celsius` and `fahrenheit`, and a sample input says `{"location": "New York, NY", "unit": "kelvin"}`. The Claude API will usually reject that request with a 400, but the rejection cannot be relied on, since the check may not run in cases such as a schema that uses `pattern`. Catching the mismatch is the developer's job: test every entry of the tool's `input_examples` array against its `input_schema` before sending.